**My understanding is that the worker's tool call limit is what cuts off stalled MCP calls in every SDK, Node included. Correct?**

Not for TypeScript. With Claude Managed Agents (beta), a TypeScript self-hosted worker that wraps an MCP server and sets no timeout on its MCP client gets its backstop from the MCP SDK. The MCP SDK's default request timeout fires after about a minute, and the hung call then becomes an error tool result. Your description fits the Python and Go SDKs, where the worker's tool call limit is the backstop and fires after 325 seconds. So when a stalled call on a TypeScript worker fails at around the one-minute mark, attribute it to the MCP SDK's default, not to the worker's limit.